Claude Cookbook includes a metaprompt recipe, a notebook that gets Claude to draft a prompt on the developer's behalf. For support ticket routing, it can produce the first version of the classification prompt, which is the prompt that contains a ticket's text and requests a one-sentence summary plus an intent. The notebook opens in Colab at https://colab.research.google.com/github/anthropics/claude-cookbooks/blob/main/misc/metaprompt.ipynb. What it returns is a first draft.